**Fetching a remote session's transcript from the command line**

To read the prompts, responses and tool calls of one remote session from a shell, two values are needed: the session's identifier and a Compliance API key. The identifier goes into the URL path, and the key follows the word `Bearer` in the `Authorization` header. The version header in this request is `anthropic-version: 2026-10-21`.

```bash
curl https://api.anthropic.com/v1/compliance/apps/sessions/remote/$CLAUDE_REMOTE_SESSION_ID/messages \
    -H 'anthropic-version: 2026-10-21' \
    -H "Authorization: Bearer $ANTHROPIC_COMPLIANCE_API_KEY"
```

This curl command calls the Claude Compliance API's Retrieve remote session messages endpoint.